A wholesale coffee supplier asks its Salesforce consultant, Henrike, for a new behaviour around its StoreConnect shop. She has to quote the job and is unsure whether it calls for custom code on the Salesforce side or can be met with what is already supported.

The `storeconnect-apex-integration` skill in the StoreConnect Agent Skills plugin for Claude addresses that question. Its subject is customer-owned Apex, meaning Salesforce-side code that belongs to the customer, together with other Salesforce-side patterns around a StoreConnect storefront. Two of its topics match Henrike's problem directly: deciding whether a requirement needs Apex, and using supported records and automation. The skill thus covers the decision that comes before any code is written. Henrike finds the plugin in the Claude marketplace, where `storeconnect-apex-integration` is one of the listed skills.